**Q: Our network team runs appliances that tidy up outgoing requests, dropping some headers and query strings. Is that harmless for the Claude Code Agent Proxy's API traffic?**

It isn't acceptable on that path. For the self-hosted Agent Proxy (public beta), make sure no device between the proxy and the Anthropic API removes headers or query parameters. The requirement holds on the direct route and equally when traffic goes through a corporate egress proxy. Ask your network team to list the devices between the Agent Proxy and the Anthropic API, which the proxy reaches on port 443, and to confirm that each one leaves headers and query parameters in place.